**What are the Java class names for Claude batch requests and results?**

*I don't know what to search for. "Bulk"? "Job"? I just want the types for the batch feature.*

Search for "batch". The feature is the Batch API, and the Claude API Java SDK gives it a dedicated subpackage, `com.anthropic.models.messages.batches`. Four classes there are the ones to know: `BatchCreateParams`, `BatchResultsParams`, `MessageBatch` and `MessageBatchIndividualResponse`. Notice the trailing `.batches` segment. A Java wildcard import of `com.anthropic.models.messages.*` doesn't reach into subpackages, so the batch types need imports of their own.

```java
import com.anthropic.models.messages.batches.BatchCreateParams;
import com.anthropic.models.messages.batches.BatchResultsParams;
import com.anthropic.models.messages.batches.MessageBatch;
import com.anthropic.models.messages.batches.MessageBatchIndividualResponse;
```